A data engineer is loading account link and unlink events into a warehouse. His first attempt guessed what each identifier was by its shape, treating all-digit strings one way and anything with a prefix another, and the guesses felt fragile.

The guessing is unnecessary. In the Compliance API activity feed (`GET /v1/compliance/activities`), both `verification_portal_account_linked` and `verification_portal_account_unlinked`, which record accounts being linked to or unlinked from the organization in the Verification Portal, include an `account_type` field stating the kind of account. Its values are:

- `"aws_account"`
- `"google_cloud_project"`
- `"user_profile"`
- `"unspecified"`

He reads `account_type` first and interprets `account_id` accordingly. More values may be added over time, so he stores the field as open text and gives his loader a fallback branch for types it has not seen, instead of a strict enumeration that rejects the row.